# Worked example: changing a running merchant agent

A team runs the merchant agent from Anthropic's `anthropics/commerce-agents` repository and plans three changes: raise `max_items_per_change`, toggle `enable_campaigns`, and try a second version of the prompt. The commerce-prompt-caching skill in the commerce-builder plugin settles each one.

**Raising `max_items_per_change`.** The merchant tool builder reads this field, as it reads `enable_analysis`, so both join the fields marked `(prompt)` in `commerce_common/config.py` and the role configs: all of them render into the static text or the tool list. `max_items_per_change` and `max_search_results` set `maxItems` and `maximum` on tool schemas. The change is therefore a redeploy, with a cache miss on the next request.

**Toggling `enable_campaigns`.** This is one of four system switches in `MerchantAgentConfig` (`merchant_agent/config.py`), beside `enable_listing_edits`, `enable_inventory` and `enable_pricing`. All four are prompt bytes, as are `enable_analysis`, `require_host_approval`, `approval_surface` and `stage_shows_preview`. Flipping a `(prompt)` field on a running deployment breaks the hit, and the same holds for a skill or an extension. The team schedules a redeploy.

**Trying a second prompt.** A variant chosen per request breaks the cache, so the team assigns the variant per deployment. If the new version is much shorter, the team checks its length, because a prefix below the model's minimum cacheable length writes nothing.

**Comparing before and after.** The skill names four counters to chart per config version: the share of input that is cache reads, `elapsed_ms`, rounds per turn, and blocked `tool_result` events broken down by gate.